**Allowing one to four guests and nothing else**

An integer type alone would accept 9 guests, and a plain string would accept any text as a departure date. To narrow the values Claude can pass, write the limits into the tool's schema and enable strict tool use on the Claude API with `strict: true`:

```json
{
  "departure_date": {"type": "string", "format": "date"},
  "guests": {"type": "integer", "enum": [1, 2, 3, 4]}
}
```

These entries go under `properties` in `input_schema`. The keywords doing the work are `enum` for the fixed list and `format` for the date, guaranteed on a `tool_use` stop.